To find out which entity filings are coming due and which have already been missed, a user of Anthropic's corporate-legal plugin picks a look-ahead window of 30, 60, 90 or 180 days, or accepts the default of the next 90 days. The command for this is `/corporate-legal:entity-compliance --report [--days 30|60|90|180]`, which runs the report mode of the entity-compliance skill found in the `anthropics/claude-for-legal` repository.